**Got a 400 with `slack_channel_set_up_settings_refused`. I take it the whole request rolled back and the channel isn't set up for Claude Tag?**

It did not roll back. Set Up Slack Channel (`POST /v1/organizations/claude_tag/slack_channels`) in the beta Claude Tag API works in two steps: it sets the channel up, then applies the `settings` you sent. HTTP 400 with `error.details.error_code` equal to `slack_channel_set_up_settings_refused` means the first step succeeded and `settings` was then refused. The channel stays set up with every setting unset.

The error's `details.slack_channel_id` holds the channel's identifier, so you can still address it. Correct the settings and send them again. The set-up request can be repeated, because a channel that is already set up is returned as the existing channel.